Reporting only what changed is the wrong approach to tab state in the Claude API's browser use tool (`browser_toolset_20260801`). After Claude closes one of four tabs, your application lists the three that remain and flags a single one with `"active": true`. The two inactive entries need no `active` field. If the last tab is gone, an empty list is acceptable and no entry needs the flag. This complete after-the-call inventory is the `tabs` array of the `browser_state` content block.